**Why does EFS onboarding care whether our end users can type whatever they like to Claude?**

The answer classifies your offering, and the classification affects which of your customers must be eligible for Enterprise Frontier Safeguards (EFS). When end users can send open-ended prompts and get open-ended output, Anthropic calls the offering "promptable". Otherwise it is non-promptable. Anthropic has a test for promptable and non-promptable offerings, so apply that test to settle the answer.

The effect shows when you hold the key and bucket. A promptable offering then needs every EFS customer to be eligible, while a non-promptable one on Claude Platform has no eligibility check. Offering EFS to your customers is in beta and requires Anthropic's approval of your company.